A school secretary has written out, step by step, how she wants Claude to plan her day. The steps are clear, but nothing in her text says what the set of instructions is called or which request it belongs to.

In a Claude skill, which is a folder of written instructions that Claude opens when a job calls for them, that information goes at the top of the SKILL.md file. Two fields sit between a pair of --- lines. The `name` field says what the skill is called, and the `description` field says when to use it:

```markdown
---
name: day-planner
description: Use this when I ask you to plan my day.
---
```

She places this block first and puts her steps underneath it, so the file opens by stating its name and its occasion.